**Could someone show a complete curl call that registers a customer's AWS KMS key with the Claude API? I learn best from something I can adapt.**

This request to the beta Create External Key endpoint registers an AWS KMS key and binds it to a user profile, which represents one of your customers:

```bash
curl https://api.anthropic.com/v1/organizations/external_keys \
    -H 'Content-Type: application/json' \
    -H 'anthropic-version: 2026-10-21' \
    -H "Authorization: Bearer $ANTHROPIC_API_KEY" \
    -d '{
          "provider_config": {
            "kms_arn": "arn:aws:kms:us-east-1:111122223333:key/abcd1234-5678-90ab-cdef-000011112222",
            "type": "aws"
          },
          "user_profile_id": "uprof_01SDCCSbTxrXDpWc1phhtcfK"
        }'
```

Replace the key ARN and the profile ID with your customer's values, and verify the profile ID, since the binding cannot be changed later. The response's `provider_config` can hold more than you sent. A sample 200 response also shows `region` (`us-east-1`) and `role_arn` (`arn:aws:iam::111122223333:role/anthropic-cmek`) next to `kms_arn` and `type`.